Some text accompanies every single message in a Claude Code session and takes up room in the context window, the limit on how much text the model can consider at once. One such piece, placed at the front of each turn, is the `CLAUDE.md` file. Resending it costs less money than its length implies: thanks to prompt caching, only the first turn misses the much cheaper cache-read rate. The discount applies to billing and not to space, so a long `CLAUDE.md` still uses context on every message.